A Go service that researches plant varieties for a garden planner has a home-made tool loop with two special cases. One branch re-sends the request when Claude's turn pauses partway. Another guards against executing a tool call that was truncated when the response ran out of output room.

The beta tool runner in the Claude API's Go SDK (`BetaToolRunner`) covers both. It resumes a `pause_turn` by itself; that stop reason appears when a server-side tool hits its iteration limit and the request must be re-sent to continue. It also doesn't run a tool call that `max_tokens`, the response's token limit, cut off, so the handler isn't invoked for the truncated call. The developer can create the runner with `client.Beta.Messages.NewToolRunner`, call `RunToCompletion()`, and drop both hand-written branches.